**What deleting a Claude chat does to remembered context**

Within 24 hours of a conversation being deleted, changed or created, Claude's memory is updated to reflect it, and a deleted conversation drops out of the synthesis (Claude's summary of insights across chats). Memory follows the retention policies already set for chat data, and all of it appears in data exports. Chat search and incognito chats fall under Enterprise data retention policies as well. These are the retention rules of legacy memory, the older experience that a few Team and Enterprise organizations still run.